**Diagnostic checklist: finding the `env` variables Claude Code ignored**

A variable in the `env` block of `.claude/settings.json` (project settings) or `.claude/settings.local.json` (local settings) seems to have no effect. Claude Code refuses variables from these files when a checked-out repository shouldn't control them. It drops each one, except for a few values that turn telemetry off. How you learn about the drop depends on how Claude Code runs.

- [ ] **Run `claude --debug`.** A dropped variable of this kind leaves a warning in the log.
- [ ] **Watch startup in a local interactive session.** If a project or local file sets one of the restricted OpenTelemetry exporter variables, a notice appears. These are the variables that turn telemetry on, choose where it goes, or choose what content it captures, and they're ignored on v2.1.282 or later.
- [ ] **Run `/status` or `claude doctor`.** Either one separates the telemetry variables that were ignored from those that turned telemetry off. The output contains names only; values never appear.
- [ ] **Don't wait for a notice in automation.** A non-interactive `-p` run shows none, and neither does an Agent SDK session. After upgrading to v2.1.282 or later, look at the collector and confirm that it still receives data.
- [ ] **Relocate what was dropped.** The general homes are your shell, user settings (`~/.claude/settings.json`), or managed settings. For telemetry variables in a job, choose user settings, managed settings, the job's environment, or a file you pass with `--settings`.